`client.messages.create()` is the call to use in the Claude Python and TypeScript SDKs when a request combines JSON outputs (`output_config.format`, which makes Claude's reply follow a schema) with server tools such as web search. The parse helpers in those two SDKs read the first `text` block, which can contain JSON or text that Claude wrote around a tool call. After `create()` returns, the application takes the JSON from the last `text` block itself.